**Q: Okay, so which failures should my MCP tool report inside its result, and how do I flag the result as an error?**

Those are Tool Execution Errors. Under the specification text in SEP-1303, a Final Model Context Protocol (MCP) proposal created 2025-08-05, they are reported in the tool result with `isError: true`, and they cover API failures, input validation errors and business logic errors. The proposal's flight booking example returns this result for a past date:

```json
"result": {
  "content": [
    {
      "type": "text",
      "text": "Dates must be in the future. Current date is 08/08/2025"
    }
  ],
  "isError": true
}
```

The model can see this text and retry with a future date. Unknown tools and server errors stay Protocol Errors, meaning standard JSON-RPC errors. Because the SEP is a historical record, verify requirements in the current MCP specification.